**How `SUMMARIZE_PROMPT` handles contradictions**

`SUMMARIZE_PROMPT`, the entity summarization template in the Claude Cookbook guide "Knowledge graph construction with Claude", includes a rule for conflicting evidence. Because an entity's profile is built from excerpts pooled across several documents, those excerpts can disagree. The Python notebook's prompt tells `claude-sonnet-5-5` to settle any such disagreement "by preferring the most specific claim". The instruction is part of the sentence that requests the summary:

```text
Write a 2-3 paragraph factual summary synthesized from the excerpts, resolving any contradictions by preferring the most specific claim.
```